**Pricing eval rows without the full viewer**

Cache writes are billed at 1.25× the model's input rate when you price eval results by hand, while the cache read price depends on the model. Manual pricing is needed in `/claude-api hillclimb`, the iterative eval loop for Claude-powered apps, only when the full report viewer is absent; otherwise the viewer handles it. Working through `results.jsonl` one row at a time, apply current prices for that row's model to its token usage. The result is the row's `cost_usd`.